**Some of our Claude Code work runs under API keys rather than personal logins. How does that get attributed in the analytics data?**

Look at the `actor` object on each Claude Code Analytics API record, which tells you which user or API key did the work. It takes one of two forms. With `type` set to `api_actor`, it carries `api_key_name`, so key-authenticated activity is listed under the key's name. With `type` set to `user_actor`, it carries `email_address`; this form is for people who authenticate through OAuth and is the most common:

```json
"actor": {
  "type": "user_actor",
  "email_address": "developer@example.com"
}
```

Check `type` first, then read whichever identifying field belongs to that form.